**`network.tlsTerminate` in Anthropic Sandbox Runtime (srt)**

`network.tlsTerminate` is an experimental setting. When it is set, srt terminates HTTPS CONNECT tunnels in-process, which lets it see the decrypted requests and filter them through `network.filterRequest`. The feature needs Node, or Bun 1.4 or later. Running it on an older Bun causes `SandboxManager.initialize` to throw.